A car-wash franchise has a .NET point-of-sale back end and a Go service that texts customers about memberships. Both should draft messages with Claude through the company's Google Cloud project, and the developer has only seen the client's Python name.

Claude Models on Google Cloud (Anthropic managed) offers an SDK client for each language, and the names differ. Both clients are in beta.

In C#, the client is `AnthropicGoogleCloudClient`:

```bash
dotnet add package Anthropic.GoogleCloud
```

In Go, the client comes from `googlecloud.NewClient()`:

```bash
go get github.com/anthropics/anthropic-sdk-go/v2/googlecloud
```

Either one resolves Google credentials and builds the base URL from the project, location, and workspace ID, so neither service has to assemble the address itself. When adapting a general Claude API sample that reads an API key, the developer replaces its import and client constructor with the Google Cloud ones.